**Where do I read more after the Zoom plugin's Component View breakout rooms page?**

That reference, part of the partner-built Zoom plugin in Anthropic's `knowledge-work-plugins` repository, points to three files. The feature support table and the reference for Component View, the Zoom Meeting SDK web view that uses `ZoomMtgEmbedded`, are in `meeting-sdk/web/component-view/SKILL.md`. Examples for Client View, which often show breakout room API methods on `ZoomMtg`, are in `meeting-sdk/web/client-view/SKILL.md`. Cross-platform breakout room notes are in `meeting-sdk/references/breakout-rooms.md`. When reading the Client View examples, keep in mind the reference's warning not to assume API parity: a needed API has to be confirmed for the view you use.